**Our managed agent runs overnight and nobody's awake to click approve. Can I just loop over the paused tool calls and allow them all?**

Don't answer `allow` to every paused call. In Claude Managed Agents (beta header `managed-agents-2026-04-01`), a call with `"evaluated_permission": "ask"` waits for a decision, and that decision should come from a person or from a rule your application applies. When the run is unattended, the answer should be `deny`. For your overnight job, POST this body to `/v1/sessions/$SESSION_ID/events`, using the paused event's `id`:

```json
{"events": [{"type": "user.tool_confirmation", "tool_use_id": "sevt_abc123", "result": "deny"}]}
```

The call keeps waiting until it gets an answer, so the job should send the denial explicitly.